A consultant named Dev keeps a paper checklist for each meeting: is a client attending, what was last said by email, and is there somewhere to meet? He can hand the whole checklist to Claude in Chrome, the extension through which Claude reads and operates web pages. With Google Calendar and Gmail open and logged in, he spells out each check in the prompt:

```
Look at my calendar and help me get ready for tomorrow.

For each meeting:
- Tell me if it's internal or external (check the attendee domains)
- Find any recent email threads with those attendees about this topic
- Flag if the meeting is missing a room (for in-person) or a video link (for remote). If it is, assign one to the meeting.
- For external meetings, note anything I should review beforehand, like relevant docs attached to the meeting or related emails.
```

Attendee domains are the parts of the email addresses after the @ sign.